The Claude Cookbook recipe "Building a moderation filter with Claude" (published March 3, 2024) extracts Claude's verdict by block type in Python. It walks `response.content`, where `response` is the result of `client.messages.create` with `claude-haiku-5-5`, keeps only the blocks whose `type` is `"text"`, joins their text and strips surrounding whitespace. The reason is that the response may start with a thinking block.

```python
return "".join(block.text for block in response.content if block.type == "text").strip()
```